`tool_result_max_bytes=-1` retrieves more of each `[Text from file ...]` entry, the extra `text` entries that hold connector text Claude passed through a file in some organizations. Without it, the Compliance API (Claude Enterprise) truncates each entry in a remote session transcript to 10,000 bytes.

```bash
curl --fail-with-body -sS -G \
  "https://api.anthropic.com/v1/compliance/apps/sessions/remote/cse_01WpQrStUvXyZaBcDeFgHjK6/messages" \
  -H "x-api-key: $ANTHROPIC_COMPLIANCE_ACCESS_KEY" \
  -H "anthropic-version: 2026-10-21" \
  --data-urlencode "tool_result_max_bytes=-1"
```

Chat messages in the Compliance API differ: their default is 10,000 characters, and their parameter is `tool_result_max_chars`.